A paralegal uses an in-house assistant and keeps a sticky note listing the names of its specialized workflows, because she can never remember them. The developer behind the tool, Tomasz, currently handles her requests by telling the model "please load that skill" and waiting for it to make a tool call.

Agent Skills, the open standard for `SKILL.md` instruction packages, has a more direct pattern called user-explicit activation. When the user types something like `/skill-name` or `$skill-name`, the harness (the application code around the model) performs the lookup and injects the skill content itself. The model receives the instructions without taking any activation action of its own.

To replace the sticky note, Tomasz can add an autocomplete widget that lists the available skills as she types, which makes direct activation discoverable.